**Event handling in a React Native Zoom Video SDK app**

The Zoom plugin is a partner-built Claude plugin for planning, building and debugging Zoom integrations, kept in Anthropic's knowledge-work-plugins repository on GitHub. One of its examples for the Zoom Video SDK on React Native is titled "Event Handling Pattern", and its central advice fits in a sentence: "Attach listener(s) early and route all event types through a centralized state handler." A listener is code registered to run when the SDK reports an event. A centralized state handler is the single place where events of every type arrive and are applied to the app's state.

The example gives priority to four groups of events. The first covers session join/leave events along with errors. The second is status changes for users, video, audio and share. Chat events and command channel events make up the third group, and the fourth consists of status events for recording and transcription.

Three steps turn this advice into a structure. Listeners are registered once, close to the root of the app or of the session. Each event payload, meaning the data that the event carries, is then mapped to a typed state update. Finally, the app keeps cleanup code that removes the listeners on unmount, when the React component is taken out of the interface, or on leave, when the user exits the session.

The opening advice and the steps line up. Registering once near the root is how listeners get attached early, and mapping payloads to typed updates is the work of the central handler.